**Q: I format the same weekly status report over and over. Can I teach Claude Desktop (Claude for Government) my format once? And will that follow me to my other computer automatically?**

What you want is a skill, which teaches Claude one task your way so you can reuse it. If your organization allows it, open **Plugins** in the sidebar and select **Add** under Skills. You can write the skill or upload one, and it then appears in your list.

When you ask for something the skill covers, such as the status report, Claude can load it on its own.

It won't show up elsewhere automatically. Skills you add stay on the computer where you added them.